A junior analyst has inherited a large workbook from a colleague who left. One tab looks wrong to her, but she is not sure whether the trouble is limited to a few cells or runs through the whole file.

`audit-xls`, part of the Statement Auditor plugin in the Claude marketplace, audits a spreadsheet for formula accuracy, errors and common mistakes. It works at three scopes: a selected range, a single sheet, or the entire model. That choice suits her uncertainty. She can scope an audit to the suspicious cells, widen it to the sheet they sit on, or cover the full model. The listing says the entire-model scope includes financial-model integrity checks such as BS balance, meaning whether the balance sheet balances.